A gateway administrator has created and tagged an Amazon Bedrock application inference profile for each team, so that AWS can bill teams separately. Now she needs Claude apps gateway to send each team's requests to the right profile.

In `gateway.yaml`, she gives every team a model id of its own under `models` and maps it to that team's profile ARN:

```yaml
models:
  - id: platform-claude-opus-4-8
    upstream_model:
      bedrock: arn:aws:bedrock:us-east-1:123456789012:application-inference-profile/abc123
  - id: data-claude-opus-4-8
    upstream_model:
      bedrock: arn:aws:bedrock:us-east-1:123456789012:application-inference-profile/def456
```

The naming matters. Each id should contain the id of the model it serves, here `claude-opus-4-8`, because that is what lets the gateway's spend meter price it. With the ids defined, she pins each identity provider group to its team's ids with policies under `managed`, ending with a `match: {}` catch-all policy.